Personal keys and service account keys can authenticate to the Admin API, Claude Platform's programmatic interface for organization management, provided that they are scoped to the organization. Either kind of key goes in the `x-api-key` header or in the `authorization: Bearer` header. The key holds the permissions of the account to which it is linked, so that account determines what the key may do.